**Q: We run Claude Desktop on our own provider, and those machines also use `allowedAdminConsoleOrgUUIDs`. Is there anything Desktop-specific I should set?**

Yes. On a computer that has `allowedAdminConsoleOrgUUIDs` and also runs Claude Desktop on your provider, set `parentSettingsBehavior` to `"merge"` in the managed settings:

```json
{
  "allowedAdminConsoleOrgUUIDs": ["xxxxxxxx-xxxx-xxxx-xxxx-xxxxxxxxxxxx"],
  "parentSettingsBehavior": "merge"
}
```

Claude Desktop passes settings to the sessions it starts, and without this value Claude Code ignores them. That includes the sandbox for Code sessions, so leaving it out means the sandbox that Claude Desktop passes along isn't applied. `allowedAdminConsoleOrgUUIDs` itself needs Claude Code 2.1.336 or later.